The head of application security at a retailer has room for two more engineers and must decide where they go: toward turning up more bugs, or toward dealing with the bugs already reported.

Anthropic's guide "Using LLMs to secure source code", dated May 27, 2026, bears on that choice. Its primary takeaway is that "discovery is now straightforward to parallelize, and the bottleneck has shifted to verification, triage, and patching." Anthropic drew this from working with security teams to find and fix vulnerabilities in their own code and in open source software.

In the guide, which covers working with Claude Opus, discovery means having models look for vulnerabilities in source code. The slower work follows it. Verification independently confirms which findings are exploitable. Triage removes duplicates, assigns severity and sets priorities. Patching applies the fix, confirms the vulnerability is nullified and searches for variants.